**Okay, I ran `ssh` in a terminal to test my broken Claude Desktop connection. How do I interpret what happened?**

There are four possible results, each with its own next step:

* **`ssh` connects.** Check whether you use one of the SSH setups that work in a terminal but not in Claude Desktop.
* **`ssh` asks or warns about the host key**, the key that the machine presents. Check that key before you answer.
* **`ssh` isn't found in PowerShell.** Install Microsoft's OpenSSH client. PowerShell is the terminal to test in on Windows, since Desktop doesn't use the `ssh` in Git Bash or WSL.
* **`ssh` fails too.** Send the output to the remote machine's administrator or to your network administrator.